Lena, a front-end developer at an agency, has logged out and back in three times, yet Claude Code keeps rejecting her prompt with:

```text
Gateway refused the request · signing in again won't change this — check with your gateway administrator · API Error: 403 ...
```

She is signed in through a Claude apps gateway, and her request came back with HTTP status 403. That means the gateway, or the upstream service behind it, refused the request. A fresh sign-in doesn't change a refusal, which is why the message directs her to a person instead of to `/login`.

Her next step is to ask the gateway administrator to look up the request. She should copy the whole message into that request for help, especially the tail beginning with `API Error:`, because that part carries the refusal the gateway returned.